**Reference: CMEK product by product**

Customer-managed encryption keys (CMEK) let you supply, from your own cloud key service, the key that Anthropic uses to encrypt certain data at rest. This reference starts from the product, because the product determines three things: what your key encrypts, what remains under Anthropic's key, and which features turn off or change.

| Product | Service that holds the key | Role needed for setup |
|---|---|---|
| Claude Platform | AWS KMS, Google Cloud KMS, or Azure Key Vault | Organization Admin |
| Claude Enterprise | AWS KMS, Google Cloud KMS, or Azure Key Vault | Owner or Primary Owner |
| Claude Platform on AWS | AWS KMS | Admin |
| Claude Models on Google Cloud (Anthropic managed) | Google Cloud KMS | Claude Admin (`roles/claude.admin`) |

**Claude Platform and Claude Enterprise** offer the same three key services, yet they are separate products for CMEK purposes. Each has its own account of what is covered, so check coverage for the one you run and don't carry a conclusion over from the other.

**Claude Platform on AWS** has a setup procedure of its own, distinct from the general AWS KMS one, even though the key lives in AWS KMS. It is for organizations that see **Account managed by AWS** in the Claude Console sidebar.

**Claude Models on Google Cloud (Anthropic managed)** uses Google Cloud KMS keys and follows the Google Cloud KMS setup, which also serves Claude Platform and Claude Enterprise.

The administrator titles look alike but belong to different products, so match the exact role name to your row before you assign the work.